**Scope of the Amazon Bedrock data retention setting**

The data retention setting in Amazon Bedrock applies across your AWS account in each region where you set it, and a project can also carry its own setting. Because of that scope, the setting reaches Claude Opus 5.6 even if it was turned on for another model. When an account already has retention enabled, for example to use Claude Fable, Bedrock retains Claude Opus 5.6 prompts and responses as well.